An interactive bedtime-story app prints Claude's tale on screen while it is still being composed. Parents complain about one thing only: the blank page between tapping "begin" and the opening words. The developer's logs record total request duration, which says little about that gap.

The metric that matches the complaint is time to first token (TTFT). It measures the time from when the prompt is sent until the model generates the first token of the response. TTFT is particularly relevant when an application uses streaming, the Claude API feature in which the model starts sending its response before the full output is complete, and aims to give users a responsive experience.

The story app streams, so TTFT is the figure to track. The measurement starts when the prompt goes out and ends at the story's first token.